**Matchers in Claude Code mods**

A matcher is a filter object given as the second argument to `on`, the function a Claude Code mod (v2.1.287 or later) uses to register hooks, its event handlers. With `{ command: 'tally' }`, a `command.run` hook runs for `/tally` and for no other command. With `{ component: 'Spinner' }`, a `ui.render` hook runs when Claude Code draws the spinner.

```javascript
on('command.run', { command: 'tally' }, async () => {
  return { text: '...' }
})
on('ui.render', { component: 'Spinner' }, async ($, e, next) => {
  return next(e)
})
```